A counterclaim or alternative model has to be acknowledged when high school science students write up an explanation or build a formal model. They get 15 minutes of sustained work for it, and the product can be a solution designed with engineering justification, an explanation backed by quantitative evidence, or a mathematical model. These requirements define Explanation/Modeling, the phase that follows Scientific Argumentation in grades 9–12 science lessons written by the `k12-lesson-plan-creation` skill from Anthropic's k12-teacher-skills repository.